**The bucket has a KMS key, so is key planning finished?**

Creating the KMS key for your Amazon S3 bucket leaves one further key decision, made for the workspace that will use the bucket. Customer-owned storage in Enterprise Frontier Safeguards (beta) works whether or not you add this second key, though Anthropic's recommendation in favor of it is strong. Review what it provides on top of the bucket's key before you choose. The option is called a customer-managed key.